A furniture maker's assembly-help chat has been running on Microsoft Foundry, and the company is considering a second deployment on AWS. Customers work through long builds, so the team wants chat summaries produced without interrupting anyone, wherever the app is hosted.

Background compaction does this: a summary request runs while the conversation goes on, and the result is swapped in afterward. It is enabled with the beta `compact-2026-09-04` and has beta status on six platforms:

- Claude API
- Amazon Bedrock
- Amazon Bedrock `bedrock-runtime`
- Claude Platform on AWS
- Claude Models on Google Cloud (Google managed)
- Microsoft Foundry

One AWS route needs different handling. On `bedrock-runtime`, the feature is reached through the InvokeModel API, and the beta is sent in the request body. Supported models also vary by platform, so the team should confirm its model on each one.